An archived Slack channel, one outside the workspace, or one that Claude's Slack app cannot see fails the confirmation that comes before setup for Claude Tag, and the request gets a 404. The app carries out this confirmation with Slack. It is part of the beta Claude Tag API's Set Up Slack Channel endpoint, `POST /v1/organizations/claude_tag/slack_channels`.